**Q: My MCP tool only looks things up and never changes anything. I assume it won't be marked as read-only unless I say so explicitly. Correct?**

Correct. The tool annotation for this is `readOnlyHint`, a boolean whose default is false, according to the best practices reference in the mcp-builder skill of the anthropics/skills repository. The annotation indicates that the tool does not modify its environment, so a lookup-only tool signals that property by setting `readOnlyHint` to true. Tool annotations exist to help MCP clients understand how a tool behaves. Like every other annotation, `readOnlyHint` is a hint and not a security guarantee, and a client should not base a security-critical decision on it alone.